An account manager has a client review on Thursday and keeps putting off the presentation because the empty first slide gives her nothing to react to.

Claude Slides addresses that starting point. According to Anthropic's announcement of September 16, 2026, Claude Slides lets a user start a presentation from a slide template instead of a blank page. She can ask Claude for a deck in any conversation, or begin from the Artifacts tab, and then edit the deck with Claude or directly. Whether she can use it today depends on her plan. The Slides template is in beta on paid plans. Pro, Max, Ultra, and Team have it on by default, and on Enterprise it stays off until an Owner turns it on.